**Q: I maintain six internal MCP servers and have to pick which ones go behind our Claude Enterprise MCP tunnel. How do I screen them?**

Check each server against three requirements. It must use the Streamable HTTP transport, it must require OAuth, and it must fit the limits for MCP servers that apply to tunnels. All three have to hold before the server can sit behind the tunnel and be added as a connector.

A server on a different transport needs to move to Streamable HTTP first, and a server that accepts unauthenticated requests needs OAuth added. Being hosted on your internal network doesn't exempt a server from any of the three.